**When to wait and retry a Claude Code model switch**

Waiting and then picking the model a second time is the right response when a Claude Code model switch is refused because of a rate limit or a 5xx status. For other causes, follow the explanation that the server supplied. Refusals such as "Model is restricted by your organization's settings" and "Model not found" are worded separately. The advice here applies to the general form of refusal, `API error: <status> ... · model not changed`.